A systems administrator at a university with a Claude Enterprise organization wants a quick terminal check of a faculty group's plugin repository before anyone connects it to claude.ai. She would rather not write a program for a one-time look.

One `curl` call to Validate Plugin Marketplace Repository, an endpoint of the Plugins API, does the job:

```bash
curl https://api.anthropic.com/v1/organizations/plugin_marketplaces/validate_repository \
    -H 'Content-Type: application/json' \
    -H 'anthropic-version: 2026-10-21' \
    -H "Authorization: Bearer $ANTHROPIC_API_KEY" \
    -d '{
          "repository_url": "https://github.com/example-org/example-marketplace",
          "ref": "main"
        }'
```

The variable `ANTHROPIC_API_KEY` holds an Admin API key with the `read:plugins` or `write:plugins` scope. `repository_url` names the public GitHub repository, and the optional `ref` picks the branch, here `main`. She swaps in the faculty group's URL and reads `valid` in the returned report. The marketplace is neither connected nor stored.